A multi-select enum without titles, as shown in Model Context Protocol (MCP) proposal SEP-1330 (created 2025-08-11), lets a user pick several plain values during elicitation. It has `type: "array"`, lists its values in `items.enum`, and gives `default` as an array rather than a single string.

```json
{
  "type": "array",
  "title": "Color Selection",
  "description": "Choose your favorite colors",
  "minItems": 1,
  "maxItems": 3,
  "items": {
    "type": "string",
    "enum": ["Red", "Green", "Blue"]
  },
  "default": ["Green"]
}
```

SEP-1330 has Final status and stands as a historical record; the current MCP specification is the authoritative reference.